Someone who reads only one finding in a research synthesis should still be able to understand it, with no need to go through the other findings. Self-contained findings of this kind, presented with clear headers and structured formatting, are what the output format calls for in synthesize-research, the skill for synthesizing user research in the product-management plugin of Anthropic's knowledge-work-plugins repository.